**What does the eval report actually require from my harness?**

*I'm using `/claude-api build-eval` on a Claude app that already has a pytest-based runner, and I want to know how much integration work the report will be.*

There is one contract: an output shape made of `results.jsonl` and a `traces/` directory, laid out according to the report's schema. The report depends on nothing else, so any existing harness can feed it. Write a thin adapter that takes what your runner produces and emits it in that shape. Your harness stays in place and isn't swapped for the scaffold, and an existing grader is likewise wrapped instead of rewritten.